**Reading an optional value safely in a Claude Code status line**

Suppose a Claude Code status line should show the 5-hour rate limit percentage. That value isn't always in the JSON on stdin: the `five_hour` window is absent before the session's first API response, for users who don't receive rate limit data, and after its reset time passes. A script copes with the gap by ending its jq path with the `// empty` fallback, as in the command below.

```bash
five_hour=$(jq -r '.rate_limits.five_hour.used_percentage // empty')
```